**Q: Ramp Data's AI Index tools break adoption down by sector and by size, correct?**

Correct, going by the tool names. The Ramp Data MCP, through which Claude users access Ramp Data, has three AI Index tools:

- `ai_index_get_adoption`
- `ai_index_get_adoption_by_sector`
- `ai_index_get_adoption_by_size`

The first has no suffix, the second ends in `_by_sector`, and the third ends in `_by_size`. All three share the stem `ai_index_get_adoption`. The AI Index is the part of Ramp Data that covers how businesses are spending on AI, and these tools account for three of the nine that the Ramp Data MCP provides.